Finance / audit-committee notification is flagged as required when a litigation matter that had no earlier reserve or disclosure is reclassified to a materiality of `reserved` or `disclosed`. The materiality thresholds that govern the flag are stored in the file `~/.claude/plugins/config/claude-for-legal/litigation-legal/CLAUDE.md`. Claude receives the instruction to raise this flag from `/matter-update`, the skill that logs dated events against a matter in the litigation-legal plugin, published in Anthropic's anthropics/claude-for-legal repository on GitHub.